# How Semgrep selects a model for each security task

Semgrep, a code security company profiled in an Anthropic case study, does not use one language model for everything. It picks the best LLM per task, from filtering false positives to generating remediation guidance. Its method breaks into four steps.

**1. Test the real pipeline.** Semgrep's AI features run on prompt chains and evaluation loops. These reference project-specific inputs (dependencies, prior fixes, dataflow traces) as well as inputs from Semgrep's non-AI analyses, and models are compared on how they perform on these chains.

**2. Benchmark and keep monitoring.** Staff Engineer Bence Nagy said: "We benchmark models against real-world data, constantly monitor performance across over 1000+ customers and let the results guide us."

**3. Tune the configuration.** Testing also shows how settings affect results. Nagy reported a counterintuitive finding: giving Claude more tokens for "thinking" made it overly cautious about security issues and too conservative in its assessments. Semgrep uses insights of this kind to fine-tune Claude's parameters for security tasks. The case study gives no version for this finding; the one Claude version it names elsewhere is Claude 3.7 Sonnet.

**4. Choose on the customer's behalf.** Product Marketing Manager Chushi Li said that, operating at the application layer, Semgrep sees model benchmarking and selection as its own responsibility rather than the customer's. Anyone can request a specific model, Li added, but customers generally trust Semgrep to choose per task.

Under this process, the case study says, Claude was unique in ranking as a top-3 model across every one of Semgrep's task-specific evaluations.